**What does /variance-analysis do in Cowork?**

`/variance-analysis` is a skill in the Finance plugin for Claude Cowork. It decomposes financial variances into their drivers, and it pairs that breakdown with narrative explanations and waterfall analysis. The skill already knows how to compare periods and how to structure commentary, so it gives you a starting point for a month-end variance write-up. It's one of eight close-week skills in the plugin, and you can customize it with your own practices. If your admin manages plugins and the Finance plugin isn't available to you yet, a plain prompt in Cowork can still produce variance commentary.